**The paper_requests field in Clinical Trial Forecast**

`paper_requests` is the field where paper requests go in the Clinical Trial Forecast skill, which is published in the anthropics/life-sciences repository and estimates the probability that a registered clinical trial meets its goal. Helper agents put requests in the field as the prompts say. The run does not send these requests anywhere. It lists them in its closing note instead.